Has this kind of AI use already been ruled on? A legal operations manager at a logistics company asks that when the finance team proposes having AI flag expense reports for review.

He can put the proposal to the policy-monitor skill of the `ai-governance-legal` plugin from Anthropic's claude-for-legal repository:

```
/ai-governance-legal:policy-monitor "We want to use AI to automatically flag expense reports for review"
```

Supplying a description runs direct query mode, which compares a proposed practice with the AI policy and the use case registry. The first row of that comparison is the use case category. The skill has Claude look up the category's status in the registry, which is read from `~/.claude/plugins/config/claude-for-legal/ai-governance-legal/CLAUDE.md`. Four statuses are possible: approved, conditional, never, or not present. That status is set beside the new use case, and the row's verdict is 🟢 Covered, 🟡 Gap or 🔴 Conflict.